**Deleting an SSH session in Claude Desktop only removes the session, doesn't it? Files on the host should be safe.**

That assumption no longer holds on third-party (3P) installs without the Admin Console. Claude Desktop v19.28495.1 (2026-12-15) changed deletion there: after the person confirms, the host's `WorktreeRemove` hook runs on the folders that the host's `WorktreeCreate` hook made.

Depending on what your hook does, it can delete uncommitted work in those folders. It can also delete the files of a disk that is mounted there. Administrators should check what their `WorktreeRemove` hook does before computers update to this version.